**If my Claude batch takes most of a day to process, does the clock for downloading results start when it finishes?**

No, it starts at creation. Results from the Message Batches API stay available for 29 days after the batch was created, so time spent processing comes out of that window. A batch that needs 20 hours leaves you a little over 28 days after it ends.

Two other numbers complete the timing picture. Most batches complete within 1 hour, and 24 hours is the maximum. For planning, expect the usual case to be under an hour, let your code tolerate a wait of up to 24 hours, and compute the download deadline as the creation time plus 29 days.